How much text belongs on a slide depends on who will see it and how. Executives in a live meeting need highly visual slides with few words. Subject-matter experts, or people reading a deck offline, are sometimes well served by detailed, word-heavy slides, and an analytical report relies on charts and tables. A presenter supplies narration and perhaps discussion, but a pre-read must tell the full story unaided. These distinctions come from the rule "Build for how it will be used" in Anthropic's pptx skill for Claude, part of the anthropics/skills repository.